**Why do my per-group totals add up to more than the org total?**

*I grouped user activity by group and expected the rows to sum to the company figure. They're higher.*

Grouped rows aren't an exclusive partition. On the Claude API's List User Activity endpoint (`GET /v1/organizations/analytics/users`, Claude Enterprise plan, `read:analytics` scope), a user is attributed to every RBAC group they held at any point during each covered UTC day, so one person can count in several rows and the sum can exceed org-level totals.

```
GET /v1/organizations/analytics/users?date=2026-02-10&group_by[]=rbac_group_id
```

`rbac_group_id` is the only supported `group_by[]` dimension, and an unsupported one returns 400. It aggregates the per-member rows per group, adds the dimension value to each row as a field, and paginates through `next_page` like an ungrouped response.